An API key that lives outside the Default workspace changes the link used to view a Claude Managed Agents (beta) session trace. The link has two variable parts: a workspace segment after `/workspaces/` and the session ID at the very end. Keys in the Default workspace use the literal `default` as the segment, and all other keys use their workspace ID. In the Java SDK the session ID comes from `session.id()`.

```java
String workspace = "default"; // your workspace ID if the key is not in the Default workspace
String traceUrl = "https://platform.claude.com/workspaces/" + workspace + "/agents/sessions/" + session.id();
```